**Migration checklist, please. I have a Messages API app using `advisor_20260301` and I'm rebuilding it on Claude Managed Agents. What breaks?**

Two things change: how you configure the advisor and how you receive what it says.

On the Messages API, `advisor_20260301` is a server tool. In Claude Managed Agents (beta), the advisor is a member of the agent's `multiagent` block:

```json
"advisor": {"type": "enabled", "model": "claude-opus-5-6"}
```

That member has no `max_uses`, `max_tokens` or `caching` field, so remove those settings when you port the config. Advisor-side prompt caching is automatic there.

For results, code that reads `advisor_tool_result` blocks has nothing to read on Managed Agents. The advice travels through thread events and lands on the primary thread as an `agent.thread_message_received` event, so rewrite the handler around that event.